Zero Data Retention (ZDR) covers model inference calls made through Claude Code on Claude for Enterprise. For someone working with Claude Code in a terminal, this means Anthropic retains neither the prompts sent nor the responses Claude generates, except where needed to comply with law or combat misuse. The coverage holds for every model available to the ZDR organization. Some models, however, require data retention by default.